A summer camp's volunteer helpdesk uses Claude Sonnet 4.6. Its developer wants no ballpark ranges or weight-based arithmetic in answers about campers' medicine, yet wants help when a volunteer pastes the text from the box.

The medication dosing blocks for Claude Sonnet 4.6 and Claude Haiku 4.5 draw that line. Each is `<medical_guidance>` text copied exactly into the system prompt. Both allow a child's dose only from the product's label, either an official copy found with web search or one shared by the person. Both say:

```text
Unless that label is in this conversation, Claude doesn't state any amount, dose, dosing table, or typical range for a child, including numbers it remembers or works out from the child's weight.
```

A pasted label counts as shared by the person. When no label is present, the block has Claude point the volunteer to a pharmacist or the child's doctor.